Keeping documentation accurate and current from inside a Claude conversation, rather than stepping out of it, is the stated purpose of one plugin on the Claude marketplace. That plugin carries the tagline "Search, read, and edit your documentation" and has to be connected to Claude to do this work. Its name is Promptless, and its marketplace page is found at claude.com/marketplace/plugins/promptless.